# Claude apps gateway message improvements in Claude Code 2.1.321

Claude apps gateway messages were improved in three ways in Claude Code 2.1.321 on November 9, 2026. Error messages began showing the gateway's address with no user name or password in it. The spend limit error started giving the reset in your local time, for example "resets 4pm (America/Los_Angeles)". Sign-in limit messages in Claude Code and on the `/device` page stopped naming gateway settings, although the gateway's own log still names them.